**Does linking an Azure subscription to Anthropic expose only its name and ID?**

It exposes more than that. The verification setup that you run while linking a subscription in Anthropic's Verification Portal gives Anthropic the Reader role on that subscription. Reader can view the subscription's resources and settings, and it can also view some data, such as logs.

Tell your Azure admins this before they run the commands, so the scope is no surprise. Keep the setup as the portal presents it, since verification checks for exactly that setup. You can remove the access at any time by following **How to revoke** on the account's page in the portal, and the subscription stays linked afterward.